**I assumed grounding Claude in a knowledge base means users just get our clipped internal notes pasted back. True?**

That isn't what Anthropic's IT support example shows. Claude's sample replies there rework each entry's short steps into a friendlier, fuller numbered list and leave the specifics intact: password.ourcompany.com, GlobalProtect and "vpn.ourcompany.com" all survive.

The VPN entry makes it clear. It has three steps, and the second reads `Open GlobalProtect, enter "vpn.ourcompany.com"`. Claude's answer has four, because that line became two: open the GlobalProtect application once it is installed, then enter "vpn.ourcompany.com" in the server field. The reply also spells out VPN as Virtual Private Network and AD as Active Directory. So the example's wording and step count differ from the entry, while the addresses and product name match it.